**Asked in a code review thread:** A teammate put `span.end()` as the last line inside the `try` block around our Anthropic Java SDK call. Looks fine to me. Is there a standard layout?

**Answer:** Move it into a `finally` block. The OpenTelemetry pattern for wrapping an Anthropic Java SDK call has three parts. `tracer.spanBuilder("summarize_issues").startSpan()` opens the application span. A try-with-resources on `span.makeCurrent()` makes that span current while the SDK call runs, for example while sending a session event. Then `span.end()` in `finally` closes it, even if the call throws.

```java
Span span = tracer.spanBuilder("summarize_issues").startSpan();
try (Scope scope = span.makeCurrent()) {
    // ... send the session event ...
} finally {
    span.end();
}
```

With this layout your span contains the SDK span, which contains the API span.